Suppose a user wants Claude to skip memory for one conversation yet keep that conversation afterward. An incognito chat is the wrong choice, since it isn't saved to chat history. The right step comes before sending the first message: open the "+" menu and turn off "Memory". In that chat, Claude neither draws on memory nor adds to it. The conversation remains in history, where searches of past chats made from other conversations can still turn it up.